Later commands that stream or send events need a session's ID, so it helps to save the ID in a shell variable as soon as a Managed Agents session is created. Requesting JSON output and extracting the `id` field with `jq -r .id` does that:

```bash
SES_B=$(ant beta:sessions create --agent "$AGENT" --environment-id "$ENV" \
  --title "Recall test (no memory)" --format json | jq -r .id)
```

The command doing the creating, as used in the "Agents that remember" workshop, is `ant beta:sessions create` from the preview `ant` CLI.